**Q: I'm building an agent with the Claude Agent SDK and want it to look up company financials, keep a log of what it does, and be stopped from running dangerous operations. Do I write three tools?**

Write one tool, and handle the other two jobs with hooks. Tools are for capabilities the agent needs, and looking up financials is such a capability: the model sees the tool in its list and calls it when it decides to.

Hooks are callbacks the SDK fires automatically on lifecycle events such as `PreToolUse` and `PostToolUse`. They are the right choice for guardrails, context injection, audit logging and blocking dangerous operations. Your log and your safety check both fall in that group. A tool only runs when the model chooses it, whereas a hook fires on its event regardless of what the model decides.